**Handover note: Claude Enterprise spend limit tooling**

You are taking over the scripts that call the Spend Limits API, a Claude Enterprise-only API for members' spend limits. Here is what I would have wanted to know at the start.

*Our plan is seat-based.* That makes usage credits a prerequisite. They are turned on at https://claude.ai/admin-settings/usage, in claude.ai Organization settings, with a toggle named either **Enable extra usage** or **Turn on usage credits**. If you find that you can't turn it on, go to the primary owner, an organization owner or our Anthropic account team. A usage-based Enterprise plan would not need this setup.

*The weekly task is reviewing increase requests,* which are members' requests for a higher limit. Start with `GET /v1/organizations/spend_limit_increase_requests` for the list, which comes with the context you need to decide. Open a single request with `GET /v1/organizations/spend_limit_increase_requests/{id}`. An Enterprise Admin API key with `read:spend_limits` covers both calls.

*Decisions need more access.* Use `POST /v1/organizations/spend_limit_increase_requests/{id}/approve` to grant a request and `POST /v1/organizations/spend_limit_increase_requests/{id}/deny` to refuse it. Both require `write:spend_limits` on the key.

*Where to look in code.* Our Java service reaches the API through `client.beta().organization().spendLimits()`, and the shell scripts use `ant beta:organization:spend-limits`. If you port anything, watch the spelling. Python uses `client.beta.organization.spend_limits` and TypeScript uses `client.beta.organization.spendLimits`. C# and Go share `client.Beta.Organization.SpendLimits`. The PHP form is `$client->beta->organization->spendLimits`, and the Rust form is `client.beta().organization().spend_limits()`.